**Claude Platform release notes: system prompts**

Among the Claude Platform release notes is a system prompts section, and it includes an entry for Claude Opus 5.6. That entry contains the system prompt, the standing instructions given to the model, that Claude Opus 5.6 uses on claude.ai and in the Claude apps. Anthropic publishes it at https://platform.claude.com/docs/en/release-notes/system-prompts/claude-opus-5-6. The published text is described as the prompt for claude.ai and the Claude apps specifically.